**`create_sdk_mcp_server` (Claude Agent SDK for Python)**

`create_sdk_mcp_server` builds an in-process MCP server from custom tools, here `greet_user`, a function defined with `@tool` under the name `greet`. The server is then registered in `mcp_servers`.

```python
server = create_sdk_mcp_server(
    name="my-tools",
    version="1.0.0",
    tools=[greet_user]
)

options = ClaudeAgentOptions(
    mcp_servers={"tools": server},
    allowed_tools=["mcp__tools__greet"]
)
```

The identifier `mcp__tools__greet` joins the `mcp_servers` key `tools` with the tool name `greet`. Listing it in `allowed_tools` lets it run without a permission prompt; availability is not controlled there.